Hebbia users choose Claude for particular kinds of work, according to Divya Mehta, Product Manager at the company. "Users choose Claude for analysis over technical documents, credit agreements, or legal documents, especially when asking nuanced questions requiring detailed and descriptive answers," she said in Anthropic's case study of Hebbia. Claude is offered there as a model choice on Hebbia's AI platform for knowledge work.